**Self-check: four questions on eager tool-input streaming in the Claude SDKs**

Assume a streamed Claude API request whose user-defined tool sets `eager_input_streaming: true`, meaning that input fragments arrive unbuffered and without the API's validation.

**1. The stream finished without an exception. Is the input safe to use?**
Not yet. The Python and TypeScript SDKs parse the fragments tolerantly: a stray unescaped quote closes a string early and trailing garbage disappears, so malformed JSON often surfaces as a shortened object. Validate against the tool's schema before every run.

**2. A response contains a `tool_use` block and `stop_reason` is `pause_turn`. Should the tool run?**
No. Continue the turn and execute nothing. The other stops besides `tool_use` also rule out execution: raise `max_tokens` and retry after `max_tokens`, trim the conversation after `model_context_window_exceeded`, and stop after `refusal` or `schema_enforcement_failed`.

**3. TypeScript code iterates with `for await (const event of stream)` and guards only `await stream.finalMessage()`. What escapes?**
The unparseable-JSON error. The TypeScript SDK builds the input at `content_block_stop`, and the rejection lands on whatever is awaited at that instant, here the loop. It lands on `finalMessage()` only when events are not iterated. Guard the iteration and the final read in one `try`.

**4. A tool runner (beta) threw a JSON parse error mid-stream. Which `tool_use_id` goes in the error `tool_result`?**
None is available, because the block never completed. The same is true when a Python stream raises. Re-issue the request.